**Too slow, too frequent or temporarily down**

A sandbox call that runs too long, one that exceeds the tool's rate limit and one that finds the tool briefly out of service each have their own code on the Claude API. The overlong call gets `execution_time_exceeded`; under programmatic tool calling, every REPL cell is additionally held to 90 seconds of wall-clock time. The rate-limited call gets `too_many_requests`, and the outage shows up as `unavailable`. Bash commands and text editor operations in the code execution tool share all three.